**Do I have to look up my other Claude Code sessions before asking Claude to message one?**

You don't. With cross-session messaging, Claude works out the target of a message on its own, so nothing has to be run first. If you want to see the reachable sessions yourself, use this command:

```text
/list-agents
```

The top line, when it is present, gives the current session's own name, which is what your other sessions use to message it. The rows beneath it are the sessions Claude can reach. Cross-session messaging requires Claude Code v2.1.224 or later on macOS and Linux (including Linux inside WSL 2), and v2.1.234 or later on native Windows.